**What goes in the `resource` field of my protected resource metadata for a Claude connector? Is the bare domain enough?**

The bare domain is enough only if it is the whole URL that users enter. In the protected resource metadata (the RFC 9728 document Claude reads to find your authorization server), `resource` must equal your remote MCP server's URL exactly as the user types it into Claude, with any path component included.

Suppose people add your server as `https://mcp.example.com/mcp`. The `resource` value must then be `https://mcp.example.com/mcp`, and `https://mcp.example.com` alone would not match. Compare the field with the URL you give users for connecting, and keep the two identical.